A museum's visitor guide answers questions from exhibit notes. The developer passes each note to the Claude Messages API with its title and link, the answers read well, but no response says which note it came from.

The notes are sent as `search_result` blocks, which carry your own text plus a `source` and `title`. Citations on these blocks are off by default, so leaving out the `citations` field yields none. Turn them on explicitly:

```json
{
  "type": "search_result",
  "source": "https://example.com/exhibits/bronze-helmet",
  "title": "Bronze Helmet",
  "content": [{ "type": "text", "text": "The helmet was found in a riverbed." }],
  "citations": { "enabled": true }
}
```

With `citations.enabled` set to `true`, Claude attaches citation references to the text blocks of its answer that draw on the result. No special prompting is required. Apply the setting to every search result in the request, since mixed settings cause an error.